Claude Code's Chrome integration, which works through the Claude in Chrome browser extension, opens new tabs for each browser task that Claude carries out. Those tabs share the login state of your browser. As a result, Claude can access any site you're already signed into. If Claude reaches a login page, it pauses and asks you to handle it manually.